An automation engineer keeps her Claude Agent SDK main session in `default` mode, where calls needing approval go to her callback. She wants one subagent, a helper that the main session delegates to, to run without any prompts, so she put `permissionMode: "bypassPermissions"` in its `AgentDefinition`. The setting didn't take effect.

Under a main session in `default` or `dontAsk` mode, a subagent normally runs in the permission mode set in its `AgentDefinition`. Two values are treated differently. Claude Code never applies `"bypassPermissions"` from the definition, an exception that requires Claude Code v2.1.267 or later. It applies `"auto"` only when auto mode, where a model classifier allows or blocks actions, is available to that subagent.

If what she needs is fewer prompts for file changes, `permissionMode: "acceptEdits"` in the definition does apply under her `default`-mode main session.